The single agent loop design requires discipline, Anthropic says in its October 22, 2026 article on folding subagents. Teams need a carefully managed system prompt, skill and tool descriptions that trigger at the right times, and deliberate handling of context windows, memory and note-taking. Anthropic advises that one central team own end-to-end quality and the system prompt, vetting every new tool and eval before it ships. Keeping that team small helps iteration move quickly and lowers coordination cost across a large organization.